**Is revoking an app integration reversible?**

*We're retiring an app but might bring it back. Can I revoke its App Attest integration now and re-enable it later?*

No, revocation is permanent. It applies to every bundle ID in the integration, cancels outstanding tokens and stops devices from requesting new ones. Bringing the app back means creating a new app integration and updating the app to pass the new client ID to `.appAttest(clientID:)` in Claude for Foundation Models, the beta Swift package for OS 27.

To revoke for a retired or compromised app, open the Claude Console's App integrations page (`platform.claude.com/keys/app-integrations`). It lists all workspaces in your organization, and the **Workspace** filter narrows it. At the end of the integration's row, open **More actions** (three dots), choose **Revoke** and confirm.